The upload bar is crawling. A parking garage operator's engineer has saved the logs from a breached server and is sending them to another machine when the administrator writes that the tunnel is archived. Should the shutdown wait for the transfer?

In the compromise response for a Claude Enterprise MCP tunnel, it should not. Each saved log file, such as `~/tunnel-logs.txt`, can hold sensitive data and has to be copied to a safe system, but the copy must not delay the next step. That step is stopping the tunnel stack, the software running in the cluster or on the host, as soon as the Owner has archived the tunnel. The engineer runs the stop commands now. Any log files that haven't been copied are copied right after the stack is stopped.